**Q: We switched off Server-side Auto mode checks in Claude Desktop months ago. That permanently stops our gateway sessions from asking the provider to review actions, right?**

It doesn't. Once Claude Code's built-in safety check ends for all organizations on February 16, 2027, Claude Desktop 19.9903.1 or later asks the model provider behind your LLM gateway for the Auto mode review even on devices where **Server-side Auto mode checks** (`inferenceGatewayAutoModeServerChecks`) is off. The one exception is the review of shell commands in **Manual** mode, which the off setting continues to stop.

**Server-side Auto mode checks** is deprecated in favor of **Allow Auto mode** (`autoModeEnabled`). If your gateway or provider can't return verdicts by that date, turn off **Allow Auto mode**, which removes Auto mode from both tabs.